A typo such as the one below is enough to fail a Claude API request, because `display` in `thinking` must hold a value that the API knows:

```json
{"display": "summary"}
```

A correctly spelled `"updates"` fails the same way unless the request carries the `thinking-display-updates-2026-08-18` beta, which enables progress updates. Correct the value to a listed one or include that beta. In both cases the 400 error reads `thinking.{type}.display: Input should be 'summarized', 'omitted'`.